An email lands in the inbox of a solutions engineer whose firm sells a parts-catalog search tool to manufacturers: "We'd like to supply our own storage and our own key. Our cloud admin can create both this afternoon." The tool runs on Claude Models on Google Cloud (Anthropic managed), and the firm offers Anthropic's safeguards to its customers.

The right reply asks the manufacturer to wait. What the customer describes is setting up its own bucket and key for Enterprise Frontier Safeguards (EFS). On Claude Models on Google Cloud (Anthropic managed) and Claude Platform on AWS, the steps for that come from the Anthropic account team of the company offering EFS.

The engineer requests those steps first. Until they have been obtained, the customer creates nothing, neither the bucket nor the key.